**GetVault and UpdateVault: one URL, two methods**

GetVault reads the details of a single vault, and UpdateVault updates that vault. These Claude Managed Agents (beta) operations address the vault, a store of credentials that Anthropic manages for the developer, by its ID on an identical path:

```
GET  /v1/vaults/{vault_id}    GetVault
POST /v1/vaults/{vault_id}    UpdateVault
```

The update uses `POST`, so only the HTTP method separates a read from a change.